The hourly view in Settings > Usage shows a member on a usage-based Claude Enterprise seat when they used Claude this week. If the member also used Claude last week, it shows how the two weeks compare. Recent usage can take a few hours to appear. The view isn't shown when the organization has turned off Member analytics, the toggle that controls whether members see usage breakdowns.